**A colleague told me Managed Agents is generally available on the direct API and only in beta on AWS. Can someone confirm?**

Your colleague is mistaken about the direct API. Claude Managed Agents is in beta on the Claude API, and it is also in beta on Claude Platform on AWS, so the status is identical on the two supported platforms. The Console agent builder, the visual interface in the Claude Console for creating and testing agents, is likewise in beta on every model. Choosing a different supported model, for example claude-opus-5-6 in place of claude-haiku-5-5, doesn't change that status. Managed Agents also has a required beta header, `managed-agents-2026-04-01`.